Tomás, a project accountant, has a question about an invoice. He knows the name of the colleague in purchasing who approved it, but he has no way to reach her. He is already working in the Claude desktop app and wonders whether he can look her up there.

His company uses Claude Desktop on third-party (3P), which sends model inference through a provider the organization configures. The Dec 10, 2026 update to its built-in Microsoft 365 connector let users find a coworker's contact details in people search. The same update added SharePoint lists and HTML pages, OneNote, and sharing links.

Whether Tomás can use the lookup depends on his admin, who chooses which of these additions are available through the connector's scope setting. If the admin has allowed it, people search is where Tomás finds his colleague's contact details.